**TypeScript, Claude tool runner: how do I read and change request params mid-loop, and are there side effects?**

Read the current request parameters from `runner.params`, and replace them with `setMessagesParams()`:

```typescript
const current = runner.params.max_tokens;
runner.setMessagesParams((params) => ({ ...params, max_tokens: current * 2 }));
```

The side effect is significant. In the beta tool runner of Claude's TypeScript SDK, calling `setMessagesParams()` or `pushMessages()` inside the loop tells the runner you're managing state yourself. That iteration's assistant message and tool result are dropped, and the next request goes out with your state. This suits a retry. If you want the turn to count, add the assistant message and a tool result yourself, and make such calls conditional so the loop can still exit.